**Stored or effective settings: choosing `include_inherited` for Claude Tag channels**

Each channel returned by `GET /v1/organizations/claude_tag/slack_channels`, the List Slack Channels endpoint in the Claude API's beta Claude Tag organization API, carries a `settings` object. The optional boolean query parameter `include_inherited` decides what that object means.

**Leave it out, or send `false`, to see what a channel stores.** In this mode `settings` holds what each channel itself stores. It suits the question "what has been configured on this channel directly?"

**Send `true` to see what applies.** Channels have settings levels above them. With `include_inherited=true`, the endpoint takes those levels into account, and `settings` holds what applies in the channel. Every member of the companion object `sources` then names the level that a value comes from. This mode answers a question such as "which model applies in this channel, and where does that value come from?"

The two objects line up by name. In the documented example response, both `settings` and `sources` contain `enabled`, `environment_id`, `guest_policy`, `instructions`, `model` and `reply_mode`. They sit in the channel object next to `id`, `type` (`"slack_channel"`), `created_at`, `updated_at` and `slack`, which holds `channel_id` and `workspace_id`.

Two conditions affect the choice:

- **A request with `true` can fail with 503.** If a settings level could not be read, the endpoint returns that status and does not resolve values against the unreadable level.
- **The value must stay fixed while paging.** To get a later page, you pass a previous response's `next_page` as the opaque `page` cursor. That cursor resumes only a request with the same `include_inherited`, so decide before fetching the first page.